Bringing your own encryption key can have two effects on the audit trail of Anthropic's human access. First, the act of attaching the key may switch that audit trail on. Second, if Anthropic preserves content for safety reasons by re-encrypting it outside your key, a distinct `cmek_preserve` event lands on the same feed as the access events. Neither effect makes a key mandatory: Access Transparency does not require customer-managed encryption keys (CMEK).